# Worked example: a BigQuery query job that writes to a table

Suppose a parameterized query must write its result to table `t` in dataset `d` of project `p`, under a billing cap. The bigquery-api skill in Anthropic's claude-tag-plugins repository documents the `configuration` object for BigQuery's `jobs.insert` method, which covers the case:

```json
{
  "configuration": {
    "query": {
      "query": "SELECT ...",
      "useLegacySql": false,
      "parameterMode": "NAMED",
      "queryParameters": [
        {"name": "x", "parameterType": {"type": "INT64"}, "parameterValue": {"value": "42"}}
      ],
      "destinationTable": {"projectId": "p", "datasetId": "d", "tableId": "t"},
      "createDisposition": "CREATE_IF_NEEDED",
      "writeDisposition": "WRITE_TRUNCATE",
      "priority": "INTERACTIVE",
      "allowLargeResults": false,
      "maximumBytesBilled": "1000000000",
      "defaultDataset": {"projectId": "p", "datasetId": "d"}
    },
    "dryRun": false,
    "labels": {"team": "data"},
    "jobTimeoutMs": "600000"
  }
}
```

**Nesting.** The SQL text, parameters, destination, dispositions, priority, byte cap and default dataset belong inside `configuration.query`. Three fields sit one level higher, directly in `configuration`: `dryRun`, `labels` and `jobTimeoutMs`.

**The parameter.** Under `NAMED` mode, this entry has a `name`, a `parameterType` and a `parameterValue`. Here `x` is an `INT64` whose value is written as the string `"42"`. An array or struct parameter would instead use `parameterType.arrayType` or `parameterType.structTypes`, with `parameterValue.arrayValues` or `parameterValue.structValues`.

**The dispositions.** `CREATE_IF_NEEDED` is the default `createDisposition`, and `CREATE_NEVER` is the alternative. The example sets `writeDisposition` to `WRITE_TRUNCATE` explicitly. Left unset, it would be `WRITE_EMPTY`, which fails if the destination already has data. `WRITE_APPEND` is the third choice.

**The cap.** `maximumBytesBilled` is a hard limit, so this job fails rather than bill more than 1000000000 bytes. The skill's reference describes the setting as "a cheap guardrail."